**Enumerating document source types for a switch statement**

*I'm writing an adapter that maps our internal attachment records onto Claude requests in C#. Before designing the mapping, I need the complete set of things a document can be built from. How many cases are there?*

Five. The Claude C# SDK represents an attached document as a `DocumentBlockParam` inside a user message, and its `Source` property is typed `DocumentBlockParamSource`, a union with these members:

- `Base64PdfSource`
- `UrlPdfSource`
- `PlainTextSource`
- `ContentBlockSource`
- `FileDocumentSource`

Your adapter picks one member per attachment and assigns it to `Source`. The outer `DocumentBlockParam` stays the same in every branch. The branch for an encoded PDF would produce:

```csharp
new DocumentBlockParam { Source = new Base64PdfSource { Data = base64String } }
```

That block then goes into the `List<ContentBlockParam>` that forms the content of a `UserMessageParam`.